# Test plan for a batch job that calls the Claude API

This plan covers a Python job that builds request bodies and sorts failures into "resend" and "stop".

**Part A: local validation.** The Claude API answers 400 `invalid_request_error` when `model`, `max_tokens` or `messages` is missing, when a parameter has the wrong type, when `messages` is empty, or when the JSON is malformed. The job screens each body first:

```python
def problems(body: dict, valid_model_ids: set) -> list:
    found = []
    if body.get("model") not in valid_model_ids:
        found.append("model is not a valid model ID")
    limit = body.get("max_tokens")
    if type(limit) is not int or limit <= 0:
        found.append("max_tokens is not a positive integer")
    if not body.get("messages"):
        found.append("messages is missing or empty")
    return found
```

The tests feed it a body with no `model`, one with `"max_tokens": "100"` (a string where an integer belongs), one with `"max_tokens": 0` and one with `"messages": []`. Each must be flagged.

**Part B: simulated responses.**

| Response | Meaning | Expected action |
| --- | --- | --- |
| 500 `api_error` | Anthropic service issue | Resend |
| 529 `overloaded_error` | Temporary overload | Resend |
| 429 `rate_limit_error` | Too many requests | Resend |
| 429 `rate_limit_error` | Monthly spend cap | Stop |
| 402 `billing_error` | Billing or payment problem | Stop |
| 403 `permission_error` | Operation not allowed for this credential | Stop |
| 413 `request_too_large` | Request exceeds size limits | Stop |

Three further cases, 400, 401 and 404, must also stop, because none of them is retryable. The suite fails if any "stop" case is sent a second time.